For its subtitle-polishing pipeline, a small studio uses a model released before Claude 4.5 and lowers `max_tokens` by hand for long films, because otherwise the request is rejected. The rejection is expected: on models earlier than Claude 4.5, the Claude API returns a validation error when input tokens plus `max_tokens` exceed the context window size. The studio can opt in to the newer handling by sending this beta header:

```
model-context-window-exceeded-2025-08-26
```

With the header, the earlier model follows the behavior that Claude 4.5 models and newer have by default. The request is accepted, and if generation reaches the window limit, it stops with `stop_reason: "model_context_window_exceeded"`, which the pipeline should check for. An input that is too large by itself still returns a 400 `invalid_request_error` ("prompt is too long") on every model.